# How to Keep Tracing and Mocking Tools Working with Anthropic's Python SDK 1.0

In version 1.0, Anthropic's Python SDK moved its HTTP layer, the part that sends requests and receives responses, from httpx to httpx2. Anthropic describes httpx2 as a maintained, API-compatible fork of httpx. The switch matters for applications whose tracing or mocking tools are built around httpx.

**Step 1: Review the release before upgrading.** Python SDK 1.0 is a breaking release, and Anthropic recommends checking it first. The migration guide shows before-and-after snippets for every change.

**Step 2: List your httpx-based tools.** Look for tracing or mocking tools that depend on httpx. Anthropic names OTel, Sentry and respx as examples.

**Step 3: Alias httpx at startup.** If you rely on any such tool, make this call when the application starts:

```python
import httpx2

httpx2.alias_httpx()
```

Skipping the call produces a silent failure. The tools stop seeing SDK traffic, and no error appears to tell you so, which means a clean run is no evidence that they are still connected.

**Step 4: Check raw responses in async code.** While you are reviewing HTTP-level code, find the places where the async client uses `with_raw_response`. In Python SDK 1.0, those results must be parsed with an `await`:

```python
await response.parse()
```